Your agent on `claude-opus-5-6` asks for a video transcode and a file listing in one response, both through custom tools. The listing is ready now, while the transcode needs several minutes. Put both answers in the next message: the listing as an ordinary result, and a short note for the transcode saying that it's underway, with its job ID. That second `tool_result` block carries `"status": "running"`. Because it's the call's first result, the Claude Messages API treats the transcode call as async and accepts its output later. This is the async tools feature, which also requires the wait tool in `tools` and a model from Claude Opus 4.8 onward.